# A conversation before purchase: Claude Models on Google Cloud (Anthropic managed)

A finance lead and a platform engineer meet before their company subscribes to Claude Models on Google Cloud (Anthropic managed).

**Finance:** Who runs this, and who bills us?

**Engineer:** It's the Claude API. Anthropic runs it, and we reach it through our Google Cloud project. Google Cloud handles access and billing.

**Finance:** We already have a Claude Enterprise organization. Does this attach to it?

**Engineer:** No. Setup creates a new Anthropic organization for the Google Cloud project. It stays separate from any Anthropic organization we have, and Claude Enterprise is no exception.

**Finance:** We also have a discount. Can I sort that out next month?

**Engineer:** Please do it first. Discounts can't be applied to past usage, so we should contact our Anthropic or Google Cloud account representative before anyone starts setup.

**Finance:** What do you need from me?

**Engineer:** Setup takes three kinds of access. The first is permission to purchase in Google Cloud Marketplace on our billing account. The second is permission to enable services on the project. The third, for the last step, is an IAM role that lets the holder open the Claude Console. Among the predefined roles, only `roles/claude.admin` on the project does that.

**Finance:** I have the purchasing permission. What do I click?

**Engineer:** Go to https://console.cloud.google.com/marketplace and find the listing named **Claude Models on Google Cloud (Anthropic managed)**. Click **Subscribe** and finish the purchase flow. Then return to the listing and click **Manage on Console**, which opens the Claude page in the Google Cloud console. The remaining steps continue from there.